The Microsoft 365 and iManage connectors play different parts in contract redlining with Claude Cowork. With Microsoft 365 connected, Claude drafts redlines as tracked changes in the Word file and saves to SharePoint. With iManage connected, Claude reads three things from the matter workspace: the incoming draft, prior redlines and the team's precedent library. Each is added as its own connector, and the user controls permissions and access.